**Prompt caching prices and minimum on Claude Sonnet 5**

Prompt caching on Claude Sonnet 5 charges a tenth of the normal input price for reading a cached prefix, the stored part of a request up to its cache point. Writing the prefix costs 1.25 times the normal input price with the default five-minute lifetime. A cached prefix on Sonnet 5 has to be at least 1,024 tokens long. When it is shorter, the Claude API caches nothing and returns no error to say so. The read price differs by model, so these figures describe Sonnet 5 specifically.